**Isn't capping file size the same as capping what Claude reads from memory?**

They are two separate controls, and both sit in your application, which runs the file operations for Claude's memory tool.

The first is about storage. Track the size of each memory file and set a ceiling on how large a file can grow.

The second is about output. Consider limiting how many characters the `view` command, which reads memory content, returns in one result. Claude can then page through the remainder using `view_range`.

A file under your storage ceiling can still be long to return in one piece, which is where the output limit helps. An output limit alone does nothing to stop files from growing on your storage.